**Q:** In review, a colleague flagged my handler for `anthropic.BashCodeExecutionToolResultBlock`. It only looks at `ReturnCode` to decide whether Claude's code execution failed. What am I missing?

**A:** You're skipping the type check. In the Anthropic Go SDK, `b.Content` on that block is a union, and it holds a normal result only when `b.Content.Type` equals `"bash_code_execution_result"`. In that case `b.Content.Stdout`, `b.Content.ReturnCode` and the generated files in `b.Content.Content` are the fields to read. Every other type value means an error, which is reported in `b.Content.ErrorCode`.

```go
case anthropic.BashCodeExecutionToolResultBlock:
    if b.Content.Type == "bash_code_execution_result" {
        fmt.Println("stdout:", b.Content.Stdout, "exit:", b.Content.ReturnCode)
    } else {
        fmt.Println("error:", b.Content.ErrorCode)
    }
```

This block is what `CodeExecutionTool20260521Param` returns on the non-beta `client.Messages.New`.